Organization-wide activity events are open to more than one kind of key in Anthropic's Compliance API. They come from the Activity Feed, and the deciding question is which scope the key holds. For a Compliance Access Key, the **Scopes** column in the **Keys** section of the claude.ai API settings page gives the answer. Every key that has `read:compliance_activities` can run the query.